Lena's research assistant sends a tiny warm-up call to the Claude API while scientists type, yet answers start no sooner. Her code rebuilds the prompt on submit and weaves the question into the same text as the papers, so it no longer matches what was warmed.

Speculative prompt caching, which warms the prompt cache during typing, gets a cache hit only when the warming request and the actual request use exactly the same context. The Claude Cookbook's Python recipe deep-copies the warmed message and appends the question as a separate text block after the cached one:

```python
import copy

cached_message = copy.deepcopy(initial_message)
cached_message["content"].append(
    {"type": "text", "text": f"Answer the user's question: {user_question}"}
)
```

`initial_message` is the message sent for warming, with its large block marked `"cache_control": {"type": "ephemeral"}`. Lena sends `cached_message` as the real request.